**Q: We've created user profiles in our Claude API organization and want to use them with Claude in Microsoft Foundry, hosted on Anthropic. How do we connect the two sides?**

The link goes through your Anthropic account team. What gets linked is the organization that holds your Foundry resource, and it is linked to the organization that creates your user profiles (the records that represent your end customers). Send the account team two values:

1. The Azure tenant ID of your Foundry resource.
2. The ID of the organization that creates your user profiles.

After that, wait for the team to confirm the link. Hold back user profile IDs until they do, because a request carrying one from your Claude API organization returns a `400` before the link exists.